Raw response access in Anthropic's C# Foundry client dates from 2026-01-14. Code that relies on it depends on the release made that day, version 0.4.0 of the Anthropic C# SDK's Foundry package, `Anthropic.Foundry`. The identifier that the Foundry client began supporting in that release was `WithRawResponse`.